**Total beginner with the Anthropic Python SDK. Could someone show a complete first call where Claude is allowed to ask for shell commands?**

Create a client, then call `client.messages.create` with the bash tool listed in `tools`. This example uses `claude-opus-5-6`:

```python
client = anthropic.Anthropic()

response = client.messages.create(
    model="claude-opus-5-6",
    max_tokens=1024,
    tools=[{"type": "bash_20250124", "name": "bash"}],
    messages=[
        {"role": "user", "content": "List all Python files in the current directory."}
    ],
)

print(response)
```

The entry `{"type": "bash_20250124", "name": "bash"}` is the whole tool definition. Printing the response shows Claude's request for a command, in a `tool_use` block, and no directory listing yet. The bash tool is a client tool, so your own application still has to run the command and return its output in a `tool_result` block.